Requesting the transcript of a remote session that is still `pending` fails with the same status code as requesting one that was deleted or never existed. That code also comes back when the session sits in an organization outside what your key can read. A Claude Enterprise exporter therefore should not assume deletion from this response alone: in all these cases the Compliance API's remote session messages endpoint answers 404 Not Found.